**Worked example: query redaction in the self-hosted Agent Proxy**

Suppose Claude Code's self-hosted Agent Proxy, which sends Anthropic a check for session requests, runs with this setting:

```
SELF_HOSTED_AGENT_PROXY_REDACT_QUERY_KEYS=api_key
```

Here is how it treats several request targets on a host such as `git.example.com`.

**`/items?api_key=abc123`**: Anthropic's check receives `api_key` with the value `redacted-by-agent-proxy`. The host gets `abc123`, and so does the request hook, the optional executable that runs before the check.

**`/items?API_KEY=abc123`**: redacted in the same way, since header and parameter names match in any letter case.

**`/items?api-key=abc123`**: not redacted. The hyphen makes it another spelling, and every spelling your tools send must be listed: `api_key,api-key`.

**`/keys/abc123/items`**: not redacted, because the setting doesn't apply to request paths.

**`/items?filter=key:abc123`**: not redacted, because the secret sits inside the value of an unlisted parameter.

**`/items?api_key=abc;123`**: answered with 400. A raw `;` or `#` beside a listed parameter has to be sent as `%3B` or `%23`.

**`/items?api_key=abc%zz`**: answered with 400 too. The proxy rejects a broken percent escape in a listed parameter's value, or in the name of any parameter.

The three unredacted cases show why query redaction counts as best effort: it acts on the names you list, and a secret elsewhere in the URL reaches the check. Keep secrets out of URLs wherever that is possible.

The destination matters as well. GitHub traffic that the proxy relays isn't covered by this setting, and if the first request went to one of Anthropic's own hosts, `abc123` would still reach Anthropic or the provider that serves the site.